# Design note: the boundaries of `claude purge`

`claude purge` is the Claude Code command for deleting locally held state. It works by project, and that scope explains most of its behavior.

**Shared files are filtered.** `~/.claude/history.jsonl` records prompts from all projects. Purging one path removes only that project's lines. With `--all` in place of a path, the command purges every project at once and deletes the whole file rather than filtering it. The cost of losing that file is up-arrow prompt recall, `Ctrl+R` history search, and `!` shell-command completion.

**Directories without project scope are skipped.** `shell-snapshots/` and `backups/` under `~/.claude/` are left as they are, and the plan output warns about them:

```text
shell-snapshots/ are not project-scoped and will not be touched
backups/ may still contain this project entry in old .claude.json snapshots (/home/user/.claude/backups)
```

The second line matters after a purge, because the project's entry can persist in an older snapshot.

**The temp directory is out of reach.** Images pasted or attached in a project's sessions are kept there, and so is each session's scratchpad, the directory Claude uses for temporary files. The purge removes neither. The images are handled by the retention sweep, the age-based cleanup that deletes them once they are older than `cleanupPeriodDays`.

**Manual deletion has no such scope.** Removing `~/.claude/projects/` yourself affects everything in it. Resume, continue, and rewind stop working for past sessions, and auto memory is lost for every project, not only the one you had in mind.